**`text_editor_code_execution_str_replace_result`**

`text_editor_code_execution_str_replace_result` describes an edit that Claude made with the `str_replace` command of `text_editor_code_execution`, the file sub-tool of the Claude API code execution tool. It has five fields. Four are numeric: `old_start`, `old_lines`, `new_start` and `new_lines`. The fifth, `lines`, presents the change in diff format.

```json
{
  "type": "text_editor_code_execution_str_replace_result",
  "old_start": 3,
  "old_lines": 1,
  "new_start": 3,
  "new_lines": 1,
  "lines": ["-  \"debug\": true", "+  \"debug\": false"]
}
```